Tomás is building an internal admin tool for a newsroom, with a form for editing how Claude Tag is configured in each Slack channel. His first draft places the edited values at the top level of the JSON body, and he wants to confirm the shape before shipping.

The values belong one level down. The Claude API's beta Update Slack Channel endpoint, `POST /v1/organizations/claude_tag/slack_channels/{id}`, has a body parameter named `settings`, of type `BetaClaudeTagSettingsUpdate`, which holds the settings to change. The outer shape looks like this:

```json
{
  "settings": {}
}
```

His form should put inside that object only the settings that the user edited. The update is partial, so anything omitted is unchanged, while a setting sent as null is cleared and the channel inherits it. If any value is refused, nothing in the request is stored.